Enabling async tools in Claude Managed Agents (beta) from C# takes one extra line in the call that starts a session. The line belongs in the request to `client.Beta.Sessions.Create`, the same request that carries `Agent` and `EnvironmentID`. The property is named `AsyncTools`, and the value that turns the feature on is an object rather than a boolean: an instance of `BetaManagedAgentsSessionAsyncToolsEnabledParams`.

```csharp
AsyncTools = new BetaManagedAgentsSessionAsyncToolsEnabledParams(),
```